`max_tokens`, the setting that caps how many tokens Claude may generate for one request, tops out at 128,000 in a Message Batches API request. Adding the beta header `output-300k-2026-03-24` lifts that ceiling to 300,000, a feature called extended output. SDK spellings differ: Java and PHP write `maxTokens`, while C# and Go write `MaxTokens`. The higher cap exists only on the Message Batches API, and the chosen model needs a batches ceiling in the output limits table. Claude Opus 5.6 and Claude Sonnet 5.6 still fail above 128,000 with the header.